**Attaching files "just in case" has a cost**

An application sends a spreadsheet with every Claude API request that offers the code execution tool, and on many turns Claude answers without running any code. If those requests include no `web_search_20260209`, `web_fetch_20260209` or later web tool, execution time is billed on such turns too. The reason is preloading: files in the request are placed on the container in advance, independent of any code execution call.